A kitchen appliance company plans to build another firm's general-purpose AI into an oven that will carry only the appliance brand. Its product counsel, Samira, wonders whether the company escapes the developer's position because it did not create the model. The ai-inventory skill, found in the ai-governance-legal plugin of Anthropic's claude-for-legal repository, has an EU AI Act role for this situation: product manufacturer.

Under the skill's test, a product manufacturer puts a general-purpose AI system, or another AI system, into a product under its own name or trademark. The skill says such a company is treated as the provider for the product, the provider being the role that otherwise belongs to whoever develops a system and markets it under its own name.

Samira owns verification of this result, since the written basis is tagged `[verify against current AI Act text]`.